**Browser tools missing although Chrome is enabled**

In a Claude Code CLI session, Claude may say it has no `mcp__claude-in-chrome__*` tools, the browser tools provided by the Chrome integration. Start diagnosing with the `Status` line that `/chrome` displays in the affected session. When that line reads Enabled, repeat your request that Claude use the browser. A second failure points you to your permission rules: open `/permissions` and delete whichever deny rule targets `mcp__claude-in-chrome`.